**Exercise: four `ant` CLI mistakes to diagnose**

Each case involves the `ant` CLI for the Claude API, where a profile is a named set of config and OAuth credentials. Find the mistake, then read the answer.

**Case 1.** A developer edits a profile's `scope` key with `ant profile set` and immediately expects new permissions.

*Answer:* Scopes are requested at login (`--scope`) and persist on the profile. An edit to `scope`, like any config edit, applies only after a fresh `ant auth login`.

**Case 2.**

```sh
-H "Authorization: Bearer $(ant auth print-credentials)"
```

*Answer:* With no flags, the command outputs the full credentials JSON. Expect an empty response or an HTTP/2 protocol error. Headers always take `--access-token`.

**Case 3.** `ANTHROPIC_API_KEY` is exported, and the developer runs:

```sh
set -a; eval "$(ant auth print-credentials --env)"; set +a
python my_script.py
```

*Answer:* The `set -a` wrapper is right, since `--env` prints bare `KEY=value` lines with no `export` for `ANTHROPIC_AUTH_TOKEN` (and `ANTHROPIC_BASE_URL` if the profile has one). The key, however, beats the token when both are set. Unset `ANTHROPIC_API_KEY` before the `eval`.

**Case 4.** `ANTHROPIC_BASE_URL` names a gateway, and `admin` is an existing profile that holds the privileged `org:admin` scope:

```sh
ant --profile admin models list
```

*Answer:* The privileged token must be kept from the gateway. Begin each command on that profile with `env -u ANTHROPIC_BASE_URL`. An existing profile also retains the base URL of its first login, so after logging in run `ant profile set base_url https://api.anthropic.com --profile admin`.